**Q: I'm new to this. I can write Python, but I have never connected to a model on AWS or kept a chat going over several messages. Where does the Claude Bedrock course teach those basics?**

Look at the module called "Working with the API" in Claude Academy's "Claude with Amazon Bedrock" course. It has 9 lessons and comes right after the course introduction. API authentication and basic requests answer your question about connecting, and conversation management addresses keeping an exchange going across multiple turns. The same module also teaches system prompts and structured output generation. You will need an AWS account with Bedrock access, which is one of the course's prerequisites.